**Split metadata is already published for our auth server and its tunnel route exists. Anything per-server to verify before the Owner adds a new MCP connector in Claude Enterprise?**

One check remains, and it concerns the new MCP server's own metadata. Open that server's `/.well-known/oauth-protected-resource` document and look at `authorization_servers`. It must list the hostname of the authorization server's tunnel route, or sign-in can fail.

If the hostname is there, continue with the standard steps for adding a custom connector. If it's missing, edit the document as step 4 of the "Publish split metadata" procedure shows. This case arises when the OAuth authorization server is inside your network or its source-IP allowlist blocks Anthropic.